**A user went off to approve our app for Claude linked billing and came back to our site, but our redirect URI was never hit. How do I find out what happened?**

You can't find out. In linked billing, part of the Claude Platform OAuth beta, three situations produce no callback, and your app has no way to distinguish them. The person may have closed the approval page. The `request_uri` from your pushed authorization request may have expired, which happens 10 minutes after you create it. Or that `request_uri` was already used, and each one works only once. For an expired or reused `request_uri`, the approval page shows an error and never sends the browser back to you. The remedy is identical for all three: create a new pushed authorization request and send the person to approve again.